**How does Claude Code find the OAuth login for a remote MCP server?**

*I wrote my own remote MCP server. Where does Claude Code look to work out which authorization server handles sign-in?*

Claude Code follows a two-step discovery chain by default. It first requests Protected Resource Metadata, defined in RFC 9728, at `/.well-known/oauth-protected-resource`. As a fallback it reads RFC 8414 authorization server metadata from `/.well-known/oauth-authorization-server`.

Custom servers aren't treated as a special case. If yours returns a `WWW-Authenticate` header that points to its authorization server, Claude Code runs the same automatic discovery that any other remote MCP (Model Context Protocol) server gets.